**How do I delete my own Claude Console account? I can't work out who to ask.**

Deleting an individual account inside an organization goes through someone who manages that account. If you use Claude for Work, Claude for Enterprise or the Console, contact your account's Primary Owner, an Owner, or your account manager and ask them to have your account deleted.

This covers a single user's account on Anthropic's commercial products. Deleting the whole organization's account is a different request, which the Primary Owner must make to Anthropic's Support team. Consumer plans such as Claude Free, Pro and Max are also handled separately from this process.